**We stopped using one part of our practice profile in the Commercial Counsel plugin. Can I just have Claude delete that section?**

Not through `/commercial-legal:customize`. One of the skill's guardrails reads "Never delete a section." When a user asks to "remove" something from the practice profile, the skill instructs Claude to set it to this value instead:

```
[Not configured]
```

Claude is also told to explain what that setting means for how the plugin will behave. The section itself stays in the profile. The Commercial Counsel plugin is the commercial-legal plugin in Anthropic's claude-for-legal repository, and its practice profile is the stored record of your team's playbook and preferences.